A Claude Code plugin whose SessionStart hook is meant to name the session or provide the first user message has no such effect if its installation completes late. Once the SessionStart hooks have already run, a newly installed plugin's values for those two purposes are disregarded. The affected output fields are `sessionTitle` and `initialUserMessage`, and the remedy is to have the plugin installed ahead of starting the session.